The owner of a small translation agency opens her weekly spending email and sees Claude API costs about a hundred times higher than she expected. Her nephew's script prints the number from Anthropic's reply with a dollar sign in front of it. The script calls the legacy Get Cost Report endpoint, `GET /v1/organizations/cost_report`, where `amount` is a decimal string in the lowest currency unit. For USD that means cents, not dollars, and the value can include fractional cents.

```json
{
  "amount": "123.78912",
  "currency": "USD"
}
```

This excerpt of a cost item represents about $1.24, not $123.79. The fix is to parse the string as a decimal number and divide by 100 before display. `currency` is currently always `"USD"`. A new integration should use `GET /v1/organizations/analytics/cost` in the Usage and Cost Analytics API.